Two founders of a small startup send their Claude Code traffic through their own proxy with custom headers. They have no IT department and no machine policy, yet after an update Priya sees:

```text
Not signed in to the Cloud gateway — run /login.
```

She is about to rewrite the proxy configuration. The version number is the thing to check first. Normally this message means an administrator requires the Claude apps gateway sign-in. On Claude Code v2.1.265, a regression also showed it in some LLM-gateway and proxy configurations that authenticate with an API key, `apiKeyHelper`, or custom headers, even when the machine had no administrator requirement.

If Priya is on v2.1.265, she updates to v2.1.266 or later. Her proxy setup and credentials can stay exactly as they are, because no configuration change is needed.